# Questions and answers: three Claude Code mod puzzles

A mod is code that Claude Code loads from a plugin as a hooks module. These questions come up when a mod seems to be absent.

**I started Claude Code interactively with `--plugin-dir`. Where will I see a problem with my mod?**
Watch the transcript for a dim line that names the mod. A session started that way hot-reloads the plugin directory, and hot-reloading sessions show the report there.

**Does that also cover mods that Claude wrote for me?**
Yes, provided that hot reloading is on for mods Claude wrote. Such a session counts as one that hot-reloads a plugin directory, so the dim transcript line applies.

**The debug log says `another plugin of that name loads first`. What happened?**
This is a name collision. Some other enabled plugin has the same name as your mod and holds that name, and as a result your hooks module doesn't load.

**In a cloud session I got `hooks modules a person installed wait for the rollout switch in this process`. What should I do?**
The message says that your mods are waiting to load. Send another message in that session.

**Is another message always the right move in a cloud session?**
No, two signs call for a new session instead. One is the phrase `could not be read` inside that refusal line. The other is the message `Mods you installed aren't running in this session`.